Splitting request handling and response handling into separate hooks is a design that reviewers of the Anthropic SDK for Ruby flag as Important, whether it shows up in a middleware or in a middleware API offered to users. The expected shape is an object that has `#call(req, nxt)`, which is the definition of a middleware given in the REVIEW.md of anthropics/anthropic-sdk-ruby.